A variance can be measured against an earlier period or against budget, and the example workflow for Anthropic's Finance & Accounting plugin shows one of each. Revenue for one quarter against the quarter before it is written `/variance-analysis revenue 2024-Q4 vs 2024-Q3`. Operating expenses for a month against budget are written `/variance-analysis opex 2024-12 vs budget`. After running both, it falls to the user to go over the waterfall analysis and supply context for any variances left unexplained, according to the plugin's README.